**Q: What does the market opportunity part of the initiating-coverage research report cover, and where do the references end up?**

In the Task 1 (Company Research) document of the initiating-coverage skill in Anthropic's financial-services repository, Market Opportunity covers five topics. It gives the sizing and methodology for the total addressable market (TAM), market growth projections, the company's serviceable market, the market share opportunity, and the penetration strategy.

References go at the end of the document in a Data Sources section. That list includes all sources used, gives dates and URLs for them, and is organized by source type.